**`timeout_error` on a paused workflow run**

`timeout_error` is an ending that a workflow run can reach even while it's paused. In Claude Managed Agents (beta), a workflow run executes a program that an agent wrote to coordinate many agents, and each run has a lifetime. Pausing doesn't stop that clock. Left alone, a paused run ends by itself only when its lifetime passes. If the session was interrupted with `user.interrupt` before the run ended, the run still sends `workflow_run.status_ended`, so a client that tracks runs by that event learns of the ending.